Running the same configuration repeatedly on the Claude API does not give the same timings. Three rounds of an unchanged Claude Opus 5.5 medium-effort agent produced p90 per-task waits for the full response (time to last token, TTLT) ranging from 10.6s through 11.2s to 12.2s, as reported in the Claude Cookbook's November 2, 2026 latency guide. With 1.6 seconds of movement and no setting changed, an apparent speedup may be noise. The guide therefore accepts a difference as real only at p < 0.05 under a bootstrap test.